**Where commercial customers find privacy contacts and further details**

An organization on a Claude for Work Team or Enterprise plan, or one building with the Anthropic API or Console, may have a privacy question for Anthropic or want further detail on its use of these commercial products. Both needs lead to the same two places. For guidance on reaching Anthropic about privacy, and for more on the commercial offerings themselves, Anthropic refers customers to its Commercial Terms and its Trust Center.